A Claude Console organization's data retention settings have no effect on calls to Claude that go through Microsoft Foundry. This holds for every kind of zero data retention (ZDR) the Console organization may have. For Foundry traffic, Anthropic configures what it retains per Azure subscription, so a customer who holds both a Console organization and a Foundry resource can't read Foundry retention from the Console side.